Mei's team gave their proxy VM a new hostname. She reruns the script that first made its certificates and gets `/etc/agent-proxy already holds certificates`, followed by `FAIL`.

The CA script for Claude Code's self-hosted Agent Proxy (public beta) stops deliberately in these cases, where `DEST` is `/etc/agent-proxy`:

```bash
case $PROXY_SAN in *'<'*) echo 'Set PROXY_SAN first' >&2; exit 1 ;; esac
if [ -e "$DEST/interception-ca.pem" ] || [ -e "$DEST/tls.crt" ]; then
  echo "$DEST already holds certificates" >&2; exit 1
fi
if [ ! -O "$DEST" ] || [ -n "$(find "$DEST" -prune \( -perm -020 -o -perm -002 \))" ]; then
  echo "Another account owns or can write $DEST" >&2; exit 1
fi
```

It refuses when `PROXY_SAN`, the address runners connect to, still holds its placeholder. It also refuses when the folder already has `interception-ca.pem` or `tls.crt`, or when another account owns or can write the folder. Mei hit the second check. To change the listener certificate's address, or to renew it, she replaces the serving CA, the certificate authority that signs that certificate.